**Q: I handle catalogs for our TikTok ads, and I assumed the TikTok for Business plugin gives Claude just one catalog tool. Is it only `catalog_get`?**

There are more than that. The TikTok for Business plugin, which connects Claude to the TikTok Ads platform, lists six catalog tools in the Claude marketplace, and `catalog_get` is one of them. The full set is:

- `catalog_get`
- `catalog_feed_get`
- `catalog_overview_get`
- `catalog_product_get`
- `catalog_set_get`
- `catalog_video_package_get`

All six names begin with `catalog_` and end with `_get`. Together they make up a quarter of the 24 tools named in the plugin's listing.